**Anthropic Privacy Center article on computer use: scope**

The Anthropic Privacy Center article "What personal data will be processed by Computer use?" describes the data handled by computer use, the beta feature that lets Claude operate a computer's interface. Its scope is Anthropic's commercial products, such as Claude for Work and the Anthropic API. Consumer products, such as Claude Free, Pro and Max, are covered separately, and so are accounts from those plans when they use Claude Code.